The rule that writes and renders accept only server-issued IDs, from Anthropic's "A guide to the anatomy of effective commerce agents" (September 2, 2026), reaches the user interface and delegated agents as well. Presentation tools, which render UI components such as cards, take IDs, and the server itself fills in the product, order, or change records. For delegates, the merchant analysis subagent reads data but never adds to the set of IDs the agent may write to.